**A one-line change that is not the whole task**

A ticket reads "enable thinking," and the diff adds the `thinking` field to a Claude API request. Before the ticket is closed, two more items deserve attention: the display defaults that come with thinking, and the limits that apply to a request once thinking is used. Claude Platform counts these alongside the field itself and each model's handling of its values. The name for the whole group is thinking configuration.